Repeat runs of the unchanged baseline pay off twice in a Claude cost-reduction search. Their first product is the noise bar, a number fixed before round 1 that says how large a delta must be to be believed. Their second product comes from the transcripts: output-token share and turns per task, which feed the round-0 diagnostic of the model×effort walk, the stage that compares models and effort levels.